# Decision Guide: Which Frontmatter Field Does a Claude Code Slash Command Need?

Frontmatter is the optional YAML block at the top of a Claude Code slash command file. The command-development skill in the plugin-dev toolkit lists five fields in its quick reference, and each answers a different need.

**Should the command be explained in /help?** Set `description`, which holds a brief description for /help. An example value is `"Review code for issues"`.

**Does the command take arguments?** Document them with `argument-hint`, for example `[pr-number] [priority]`.

**Should its tool access be limited?** The field for restricting tools is `allowed-tools`, with a value such as `Read, Bash(git:*)`.

**Is a particular model wanted?** Name it in `model`. The example values given are `sonnet`, `opus` and `haiku`.

**Should the command run only manually?** Setting `disable-model-invocation` to `true` makes it a manual-only command.

One of the skill's patterns needs only two of the five fields:

```markdown
---
description: Show Git status
allowed-tools: Bash(git:*)
---

Current status: !`git status`
Recent commits: !`git log --oneline -5`
```

**Is more detail required?** Two reference files in the skill go further. For a field's type, its default, when to use it, examples, validation or common errors, the file is frontmatter-reference.md, which holds the complete field specifications. For a command that belongs to a plugin, plugin-features-reference.md explains discovery and organization, use of the `${CLAUDE_PLUGIN_ROOT}` environment variable, the configuration, template and multi-script patterns, integration with plugin agents, skills and hooks, and validation and error handling.